Students' personal data must stay protected when an educator describes a class to an AI assistant, even while covering the students' backgrounds, AI experience and reasons for learning. The same conversation includes course details, the teaching situation, and limits like short class time, access to technology or institutional policies. Supplying this information is how an educator begins the "Mapping Your Teaching Context" exercise in Claude Academy's course on teaching AI Fluency.